`artifactsEmbeddedVideosEnabled` is the key that an admin of Claude Desktop on third-party (3P) uses to turn off videos on slides, which are on by default. With the value `false`, a slide links to the video instead of playing it. Update devices to Claude Desktop 20.3155.0 or later before setting the key, because an earlier version doesn't recognize it.

```json
{
  "artifactsEmbeddedVideosEnabled": false
}
```